**Q: Before I wire it into a billing dashboard, what data does the Zoom plugin's `getMeetingUsage` helper hand back for a finished meeting?**

It returns one object combining meeting-level and per-person figures from the Zoom Reports API. As written in the minutes-calculation guide of the partner-built Zoom plugin (anthropics/knowledge-work-plugins), that object holds the meeting ID, topic, start and end times, `hostMinutes` (the meeting's duration), a rounded `totalParticipantMinutes` and `participantCount`. Its `participants` list has one entry per participant with `name`, `email` (read from `user_email`) and `durationMinutes`.

```javascript
return {
  meetingId: meetingId,
  topic: meeting.data.topic,
  startTime: meeting.data.start_time,
  endTime: meeting.data.end_time,
  hostMinutes: meeting.data.duration, // Meeting duration in minutes
  totalParticipantMinutes: Math.round(totalParticipantMinutes),
  participantCount: participants.data.participants.length,
  participants: participantMinutes
};
```